`earlierNames` is a setting in the server values file (`cma-server-values.yaml`) of self-hosted Claude Managed Agents on Kubernetes. `helm upgrade` requires it when you upgrade from release 0.15.0 or earlier. Its value follows the name of your server's Deployment: `true` for `cma-onprem`, `false` for `cma-server`. With `true`, your commands use the earlier object names. Keep the setting in the file for later upgrades.

```yaml
# For a server Deployment named cma-onprem
earlierNames: true
```